**Writing unit tests for my memory handler's path filter. Which bad inputs belong in the suite?**

Cover three families of input that a handler for Claude's memory tool should screen for:

- Paths that don't start with `/memories`.
- Paths containing traversal sequences, including `../`, the backslash form `..\\` and any other traversal pattern. `/memories/../../secrets.env` is a good case because it passes the prefix test yet escapes the directory.
- URL-encoded traversal, such as `%2e%2e%2f`, which a literal search for `../` would miss.

Run these cases against every command your handler implements, since every path in every command must be validated. String checks are only part of the defense. Resolving the path to its canonical form and confirming that it stays within the memory directory is a further safeguard worth testing.